**`client.organization().rbac_roles()` in the Anthropic Rust SDK**

`client.organization().rbac_roles()` is the Anthropic Rust SDK resource for an organization's RBAC (role-based access control) roles. It offers two methods, and both of them only read data. Awaiting either call yields the type in the last column below. The resource has no create, update or delete method.

| Method | Endpoint | Returns |
| --- | --- | --- |
| `retrieve(RbacRoleRetrieveParams)` | `GET /v1/organizations/rbac_roles/{rbac_role_id}` | `RbacRole` |
| `list(RbacRoleListParams)` | `GET /v1/organizations/rbac_roles` | `Page<RbacRole>` |